**Q: Hi! First time poking at the MCP Inspector. I picked my tool and typed in the inputs, and my notes say to hit "Run Tool", but all I see is "Execute Tool". Is that something different?**

It is the same action under a new label. "Run Tool" is the version 1 name, and version 2 of the MCP Inspector calls the button "Execute Tool". The Python MCP SDK's `mcp dev` command now launches version 2, so that is the wording you should expect. Click it after filling in the tool's input fields, then check the result for success and for the output you intended. Older screenshots and videos of the inspector may still show "Run Tool".